**Q: I'm writing the prerequisites for an internal TypeScript starter kit that uploads documents to Claude. What SDK version do I list, and do people need to enable a beta?**

List `@anthropic-ai/sdk` 0.119.0 or later. That is the minimum for the out-of-beta Files API in TypeScript. No beta opt-in belongs in your instructions: the methods are called on `client.files`, and the requests carry no beta header.

```typescript
import Anthropic from "@anthropic-ai/sdk";

const client = new Anthropic();
for await (const f of client.files.list()) {
  console.log(`${f.id}: ${f.filename} (${f.size_bytes} bytes)`);
}
```

It's worth adding a note for anyone pasting in older snippets. Code written during the beta used the header `files-api-2025-04-14`, and that code should move off it. Also mention that the Files API is unavailable on Amazon Bedrock and Google Vertex AI.